`authorization_token` is the parameter in a server definition that carries an access token for Model Context Protocol (MCP) servers requiring OAuth. With the beta MCP connector in the Messages API, the developer completes the OAuth flow and obtains the token before calling the API. Refreshing the token as needed is also the developer's job.

```json
{
  "mcp_servers": [
    {
      "type": "url",
      "url": "https://example-server.modelcontextprotocol.io/sse",
      "name": "authenticated-server",
      "authorization_token": "YOUR_ACCESS_TOKEN_HERE"
    }
  ]
}
```